**Planning to skip backups, since I figure anything deleted can be fetched later from the Compliance API. Sound plan?**

No. The Claude Compliance API is not a recovery tool, and once content is gone it cannot return it. Four kinds of loss are permanent as far as the API is concerned:

- remote sessions (sessions that ran in the cloud) that were deleted
- chat content that a user deleted in claude.ai
- content hard-deleted through the Compliance API itself
- content removed by your organization's retention policy

Timing is what matters here. Export whatever you want to keep while it still exists, because an export attempted after the deletion finds nothing to retrieve.